# Code review: committing an MCP Inspector catalog

A pull request adds two files so that a team can share its MCP Inspector servers: the `mcp.json` below, as saved by the Inspector, and `secret-key`, a passphrase that the author made up for encrypting the Inspector's secrets file.

```json
{
  "mcpServers": {
    "my-stdio-server": {
      "command": "node",
      "args": ["build/index.js"],
      "env": { "API_KEY": "" }
    },
    "my-remote-server": {
      "type": "streamable-http",
      "url": "https://api.example.com/mcp",
      "headers": { "Authorization": "Bearer abc123" }
    }
  }
}
```

**`API_KEY` is blank: fine.** The blank is intended. On save, the Inspector keeps the name of each `env` key in `mcp.json` and moves its value to the secret store. That store also holds acquired OAuth access, refresh and IdP session tokens, each server's OAuth client secret, and the enterprise IdP client secret from Client Settings. Keeping these out of `mcp.json`, `client.json` and `oauth.json` is what lets those files be committed, shared or synced.

**The `Authorization` header: blocking.** The Inspector does not relocate `headers`. They are saved verbatim, so this bearer token would enter the repository. Remove it before merging.

**The `secret-key` file: blocking.** An encryption key belongs outside any repository, and away from the secrets file and its backups. It should also be generated, not chosen:

```bash
(umask 077 && openssl rand -base64 32 > ~/.config/mcp-inspector/secret-key)
```

Encryption of the file store is opt-in. Once a key is supplied, the Inspector stretches the passphrase with scrypt, using a fresh random salt on each write, and encrypts the file with AES-256-GCM. Drop `secret-key` from the pull request.